Giving an AI an outcome instead of a prompt, and letting it keep working until it finishes, was the capability that one investment firm called a "gamechanger" in 2026. Better models were only part of the cause; the harnesses built around models, Claude Code among them, also counted. The shift took the firm from AI that searches to AI that does work, according to Charlie Flanagan, the Chief AI Officer at Balyasny Asset Management.